**Q: We already run a key-value store, so I'd love to keep our Claude Agent SDK sessions there. What data layout does the reference example use?**

The key-value reference adapter for `SessionStore`, the SDK's interface for mirroring transcripts to external storage, uses Redis as its example and keeps two kinds of structure. Each transcript gets its own list: `append()` pushes entries onto the list, and `load()` fetches them with a range read. Alongside those lists, it maintains a sorted index of sessions.

You'll find the TypeScript code in `examples/session-stores/redis` in `anthropics/claude-agent-sdk-typescript`. For Python, look for `redis_session_store.py` under `examples/session_stores/` in `anthropics/claude-agent-sdk-python`. Neither is published as a package, so copy the adapter, install your store's client, and adapt the code.